**Q: I'm getting a 401 from the Zoom Meeting SDK on iOS. Is it reasonable to suspect the signature my backend generates, or even the clock?**

Yes, both are on the list. The fast decision tree in the Meeting SDK iOS 5-Minute Preflight Runbook, part of the partner-built Zoom plugin for Claude, points 401 or signature errors to three suspects: the backend signature claims, time skew, or an app credentials mismatch. The signature in question is the backend-generated Meeting SDK signature/JWT, and the app credentials are the Meeting SDK Client ID and Secret, so a mismatch there is the third thing to check.